A software vendor sells a log-labelling product that customers deploy on different clouds: some on AWS, some on Google Cloud, some on Microsoft's. The product relies on Claude answering without reasoning first, and the architect needs to know whether that works everywhere or is still experimental on some clouds.

Turning off thinking is a stable feature on the Claude API, Amazon Bedrock, Amazon Bedrock (bedrock-runtime), Claude Platform on AWS, Claude Models on Google Cloud (both Anthropic managed and Google managed) and Microsoft Foundry. The per-model rules are the same on each: Claude Sonnet 5.5 takes `thinking.type` set to `"between_tools"`, and Claude Haiku 5.5 and Claude Opus 5 take `"disabled"`, at `high` effort or lower. The feature is available on select models, through the Messages API only. It is eligible for zero data retention, with restrictions that apply to Covered Models.